When a Claude model turns out not to be offered at the location that Claude Code is using, the user may need to move to a supported location or name a supported model. The location comes from `CLOUD_ML_REGION`, which can be `global`, a multi-region value such as `us`, or a region such as `us-east5`. The underlying cause is that model availability on Google Cloud's Agent Platform, previously Vertex AI, varies across those three kinds of location.